Joe Renner is a researcher on the applied AI team at Hebbia, an AI platform for institutional finance. As reported on claude.com on July 13, 2026, he runs each new Claude model against Hebbia's benchmark, a battery of tests replicating key finance knowledge-worker use cases. One test covers question answering and citation finding over financial documents. Another runs through Hebbia's agent system, with the tools its chat product uses, on the kind of open-ended, multi-source analysis that a customer actually does.